A lawyer for an irreverent streetwear label worries that a crude brand name will be refused in the United States for being offensive. The `/ip-legal:clearance` skill in the ip-legal plugin of Anthropic's claude-for-legal repository includes a note on scandalous and immoral marks. It states that after *Iancu v. Brunetti* (2019) and *Matal v. Tam* (2017), the USPTO no longer refuses registration on those bases. According to the skill, the surviving statutory bar in this zone is false connection under §2(a), meaning a mark that falsely suggests a connection with a person, institution or national symbol. Claude is therefore told to apply false connection and not to flag under the struck-down bars. For the streetwear name, the check asks whether it invokes a specific identifiable person or institution. The other knockout bars still apply.